Tagging a product review with a brief category, or looking up a single item, improves only slightly when Claude reasons first, and Claude spends little reasoning on requests like these. A question that hinges on a fact Claude does not have is not rescued by reasoning either, since no missing facts are added along the way. Both limits apply to thinking, the Claude API feature for work done ahead of an answer.